Before launch, a tester on a hiking-trail guide app is asked to list every way an answer from `claude-opus-5-6` can come to an end. Her draft has two rows, "worked" and "crashed".

The Claude Messages API already supplies the list. Each successful response includes `stop_reason`, a field saying why Claude stopped generating, and it takes one of nine values:

- `end_turn`
- `max_tokens`
- `stop_sequence`
- `tool_use`
- `pause_turn`
- `refusal`
- `model_context_window_exceeded`
- `schema_enforcement_failed`
- `server_timeout` (beta)

Her "worked" row therefore splits into nine cases, since a cut-off trail description or a declined question still arrives as a successful response with a `stop_reason`. The "crashed" row is a different category. When the API fails to process a request, it reports an error, and that case needs its own tests apart from the stop reasons.